The forward slash, typed in the example MCP (Model Context Protocol) client command-line interface from the Building with the Claude API course, makes the server's available prompts appear as commands. The interface starts with `uv run main.py`. Entering `/format plan.md` runs the prompt named "format", which rewrites the contents of a document in Markdown format. Selecting a prompt may bring up options to choose from, such as document IDs, and then the complete prompt is sent to Claude.

```
uv run main.py
/format plan.md
```